`toJSON()` is the call that separates the TypeScript form of a hand-written browser toolset request from the Python form. With the beta browser toolset in the Anthropic SDKs, a driver is the object that operates the browser for Claude. When you call `client.beta.messages.create` yourself rather than using the tool runner, TypeScript needs the result of `toJSON()` in the array, and Python has no such step.

```typescript
tools: [browser.toJSON()],
```

```python
tools=[browser],
```